**Briefing: four Zoom `:master` scopes for subaccount data**

Zoom's classic OAuth scopes that end in `:master` concern the data of subaccounts. This briefing covers four of them as listed in `classic-scopes.md`, the reference bundled with the Zoom plugin for Claude in Anthropic's knowledge-work-plugins repository.

**SMS.** The description of `phone_sms:master` says that it views and manages all sub accounts' Zoom Phone SMS information. Every API under it is a Get call, though: Get user's SMS sessions, Get account's SMS sessions, Get SMS by message ID, and Get SMS session details. The list omits Post SMS message.

**Voicemail.** `phone_voicemail:master` views and manages subaccounts' call voicemails. Delete a voicemail sits beside five retrieval APIs: Get user's voicemails, Get account voicemails, Get voicemail details, Get user voicemail details from a call log, and Download a phone voicemail.

**Recordings.** For sub accounts' user recordings, `recording:master` provides viewing and management. Among its APIs are List all recordings, List an account's recordings, List archived files and Get meeting recordings, plus calls that delete and recover recordings, get and update meeting recording settings, and manage recording registrants and registration questions. Get a meeting transcript is missing from its list.

**Reports.** Unlike the other three, `report:master` is described only as viewing: "View sub account's report data". It lists meeting reports (detail, participant, poll, Q&A, survey, activities) and webinar reports (detail, participant, poll, Q&A). Also included are daily usage, cloud recording usage, telephone, billing, billing invoice, operation logs, remote support, sign-in/sign-out activity, upcoming events, and active or inactive host reports, as well as the history meeting and webinar list.